**Explicit and hosted computer tools in the computer-use-best-practices demo**

The computer-use-best-practices project in Anthropic's claude-quickstarts repository is a macOS reference implementation in which Claude controls a desktop. A tool declaration is the description of a tool that an API request gives to the model, and the demo can declare its `computer` tool in two ways.

The default is an explicit definition. The tool's name, description and JSON schema are written out in `computer_use/tools/computer.py`, so a developer can read and edit exactly what the model sees, with no server-side defaults involved.

This transparency costs safety classifier coverage. According to the project's README, the Claude API runs its computer-use-specific safety classifiers, including prompt-injection detection on screenshot content, only when a request declares the Anthropic-defined computer tool. A request with the explicit schema travels the generic safety path. The developer then depends on their own mitigations: system prompt instructions, isolation in a virtual machine, and monitoring.

Hosted mode brings in those classifiers. It is turned on with `cfg.use_hosted_computer_tool = True` or with an environment variable:

```bash
CU_USE_HOSTED_COMPUTER_TOOL=true python -m computer_use "open TextEdit and type hello world"
```

Nothing changes except the declaration of `computer`. The `computer_batch`, `browser` and `bash` tools and the rest remain explicit, and every tool still executes locally.

On the first-party API, the hosted declaration is a toolset:

```json
{"type": "computer_toolset_20260801"}
```

This single entry has no name and declares one member tool for each action. It needs no beta header and no display size. Coordinates are expressed in screenshot pixels, and the screenshots that the client sends establish that frame.